**An internal ticket system and the choice of platform**

To let an agent use a private MCP server in front of an internal ticket system, look at which platform serves Claude Managed Agents (beta) for you. Anthropic makes the connection to MCP servers, not your worker, so swapping a cloud environment for a self-hosted sandbox leaves the situation as it was. The feature built for this connection exists only on the Claude API, whichever environment you pick. It is the MCP tunnel, a research preview that requires an access request.